**A conversation about a deploy tool and a shell**

Two engineers are planning a self-hosted sandbox for Claude Managed Agents (beta), which they use through Claude Platform on AWS. Their worker, the process that serves the agent's sessions, runs on their own host. The agent has the `bash` tool and a custom tool that triggers deployments.

**Ines:** I set the deploy tool's permission policy to `always_ask`. That covers its token, right?

**Tomas:** It covers one thing: whether the model's call to that tool runs. Where does the token live?

**Ines:** In a file on the worker's host, next to the tool's script.

**Tomas:** Then the policy doesn't protect it. The agent's `bash` commands count as code on that host, and the policy won't stop them from reading the token or running the script directly.

**Ines:** Doesn't Anthropic wall tools off from each other?

**Tomas:** Its security boundary ends at the sandbox. Separating one tool execution from another inside it is completely our job.

**Ines:** So the deploy tool has to move.

**Tomas:** Yes, into a process that the sandbox can't reach. The same goes for a custom tool that needs `auto`.

**Ines:** Is there anything else that a shell command shouldn't be able to touch?

**Tomas:** Two things, since we're on a cloud platform: the worker's cloud credentials and the cloud metadata server. Tool calls have to execute somewhere cut off from both. That rule is the same on every cloud platform that offers Managed Agents.